**Q: Once I see the message I want from `ClaudeSDKClient.receive_response()`, I `break` out of the `async for`. That's normal Python, so it should be fine with the Agent SDK, right?**

It's a pattern to avoid here. When you iterate over messages from `ClaudeSDKClient` in the Python Agent SDK (`claude-agent-sdk`), leaving the loop early with `break` can cause asyncio cleanup issues. Let the iteration finish on its own, or use a flag to record that you already found what you needed. `receive_response()` ends by itself after the `ResultMessage`, so the loop has a natural stopping point.

```python
import asyncio
from claude_agent_sdk import ClaudeSDKClient, AssistantMessage


async def main():
    async with ClaudeSDKClient() as client:
        await client.query("Hello Claude")
        found = False
        async for message in client.receive_response():
            if not found and isinstance(message, AssistantMessage):
                print(message)
                found = True  # flag instead of break


asyncio.run(main())
```